# How to prepare a session with hooks in the TypeScript Agent SDK

These steps use `hookSpecificOutput`, the event-specific object in a hook's synchronous return value. Its `hookEventName` must name the event being handled.

**Step 1: make freshly installed skills usable.** When a `SessionStart` hook installs skills, return `reloadSkills: true`. Skill and command directories are then scanned again once the SessionStart hooks finish, and the new skills are available in that same session. The event also accepts `additionalContext`, `initialUserMessage`, `sessionTitle` and `watchPaths`, an array of strings.

```typescript
return {
  hookSpecificOutput: {
    hookEventName: "SessionStart",
    sessionTitle: "Docs cleanup",
    watchPaths: ["/work/app/package.json"],
    reloadSkills: true,
  },
};
```

**Step 2: supply watch paths from later events.** `CwdChanged` and `FileChanged` hooks can each return an optional `watchPaths` string array, their only event-specific field.

**Step 3: report a worktree's location.** A `WorktreeCreate` hook's `hookSpecificOutput` has a `worktreePath` string, and it is required:

```typescript
return {
  hookSpecificOutput: {
    hookEventName: "WorktreeCreate",
    worktreePath: "/work/trees/docs-cleanup",
  },
};
```

**Step 4: screen prompts.** A `UserPromptSubmit` hook can set `additionalContext`, `sessionTitle` and `suppressOriginalPrompt`. The last one applies when the top-level `decision` is `"block"`, and it leaves the original prompt out of the block message.

```typescript
return {
  decision: "block",
  reason: "Prompt is too long for this workflow.",
  hookSpecificOutput: {
    hookEventName: "UserPromptSubmit",
    suppressOriginalPrompt: true,
  },
};
```